On a bare build machine, an agent working on a warehouse shift-scheduling tool needs today's Claude API documentation. It has a shell and nothing else, and it announces that the docs are probably blocked without trying them.

The first choice would be the Claude Platform docs MCP server, a set of agent tools that includes `search_docs` and `get_doc`. When those tools are not available, or a call to one of them fails, the fallback is a web fetch tool or `curl`. Claude Platform documentation URLs on platform.claude.com that end in `.md` return Markdown, so the agent can read the response directly:

```bash
curl https://platform.claude.com/docs/en/about-claude/models/overview.md
```

That request returns the Models Overview page as Markdown text. The agent should attempt the fetch and look at the result, and not assume in advance that access is blocked.